**Three tool families in the Valuecase App, compared**

Valuecase MCP connects Claude to a user's Valuecase workspace so that digital sales rooms and onboarding spaces can be created, managed, and monitored from within the conversation. The Valuecase App's page on the Claude marketplace lists the tools by name. Three families among them can be compared by subject and by naming pattern.

| Family | Subject | Tools |
|---|---|---|
| Content editing | Changing what a space contains | `add_or_edit_content_items`, `edit_content_item`, `delete_content_items`, `insert_asset_library_item`, `get_content_editing_guide` |
| Structure and details | Retrieving information about a space | `get_space_summary`, `get_space_content_tree`, `get_content_outline`, `get_block`, `get_block_types`, `get_visibility_options` |
| Activity and people | Plans, forms, comments and owners | `list_space_action_plans`, `list_space_form_submissions`, `list_space_comments`, `create_space_comment`, `list_space_owners` |

The structure family is the most uniform, since all six of its names start with `get_`. The content-editing family runs the other way. Four of its five names open with a verb of change (add or edit, edit, delete, insert), and the exception is `get_content_editing_guide`. The activity family consists mostly of `list_space_` tools, four in all, while `create_space_comment` is the one member named for creating something.

Singular and plural forms differ within the content-editing group, which matters when writing the identifiers exactly. The tool `edit_content_item` ends in the singular, while `add_or_edit_content_items` and `delete_content_items` end in the plural.